A DevOps engineer repointed the gateway alias `acme-claude-sonnet-4` at Claude Sonnet 5 without renaming it. She then told the app that the alias is really `claude-sonnet-5`, yet Claude Code goes by the model in the old name.

In Claude Desktop on 3P, the `behavesAs` attribute of an `inferenceModels` entry names the Claude model behind an ID. It has an exception: if the entry's `name` contains a Claude model name with its version, as `acme-claude-sonnet-4` does, Claude Code uses that model and ignores `behavesAs`. For such an entry, `behavesAs` should name that same model.

Because her ID serves a different model, the fix is to rename it so that it contains no version. The entry's `name` must match the ID that the gateway's `/v1/models` endpoint returns:

```json
[{"name": "acme-default", "behavesAs": "claude-sonnet-5"}]
```